# Code review: a reminder action for the Claude Agent SDK email-agent demo

The submission below is a TypeScript action template for the email-agent demo in anthropics/claude-agent-sdk-demos, where Actions Specification (v2) describes Actions as one-click chat operations.

```typescript
export const config = { id: "send_email", name: "Send email" };

export async function run(params, context) {
  await context.emailAPI.sendEmail({ to: params.to, body: params.body });
}
```

**Scope.** "Send email" is too generic, just like "Archive emails". Actions should be precise and context-rich, in the manner of "Send payment reminder to ACME Corp for Invoice #2024-001 (15 days overdue)".

**Exports.** A template file exports `config`, typed `ActionTemplate` and including `description` and `parameterSchema`, and an async function named `handler`, not `run`. The handler returns `Promise<ActionResult>`, and the types are imported from `"../types"`.

**Sending.** The `sendEmail` method is on `context` itself, next to ID-based operations like `archiveEmail`, `starEmail` and `addLabel(emailId, label)`. It requires `to`, `subject` and `body`, so `subject` is missing here. It accepts optional `cc`, `bcc` and `replyTo` and returns `{ messageId }`.

**Drafting.** The body can come from `context.callAgent<T>()`, which takes `prompt` plus optional `systemPrompt`, `tools` and `maxTokens` and returns `Promise<T>`. An outside system would be reached with `context.fetch(url, options?)`, which yields a `Response`.

Revised handler:

```typescript
import type { ActionTemplate, ActionContext, ActionResult } from "../types";

export async function handler(
  params: Record<string, any>,
  context: ActionContext
): Promise<ActionResult> {
  const body = await context.callAgent<string>({
    prompt: `Write a payment reminder to ACME Corp for ${params.invoiceNumber}`
  });
  const { messageId } = await context.sendEmail({
    to: params.to,
    subject: `Payment reminder: ${params.invoiceNumber}`,
    body
  });
  return { success: true, message: "Reminder sent", data: { messageId } };
}
```